To learn whether a deletion went through after the beta Claude Tag API for Claude Enterprise organizations answered `503`, send the same request again. A `404` on that repeated `DELETE` shows that the resource no longer exists. For a Claude Tag Bundle credential, don't draw that conclusion until you confirm that it isn't present under a new ID, which happens when someone replaces the secret in claude.ai.